Kwame is a cloud engineer at a university research office. The Claude admin has asked him for "the Google credentials" so that Claude Desktop, deployed on third-party inference, can reach BigQuery. He isn't sure what kind of credential to make or which values to send back.

What's needed is an OAuth client for Google's remote MCP servers, made in the office's own Google Cloud project. If the project lacks an OAuth consent screen, Kwame configures that first. Then, in the Google Cloud Console, he opens **APIs & Services → Credentials**, chooses **Create credentials → OAuth client ID**, and selects **Desktop app** as the application type.

When Google displays the new client, he copies two values. The **Client ID** ends in `.apps.googleusercontent.com`, and the **Client secret** begins with `GOCSPX-`. The admin enters both in the server's entry in the Enterprise Admin Console.